# How to list Managed Agents deployment runs with curl

A deployment run is the record that a Managed Agents deployment produces when it fires, either from its cron schedule or from a manual start. The Claude API returns these records from the beta List Deployment Runs endpoint. These steps fetch them from a shell.

**Step 1: Make the key available.** Put your API key in the `ANTHROPIC_API_KEY` environment variable. The request carries the key as a bearer token in the `Authorization` header.

**Step 2: Send a GET request.** The address is `https://api.anthropic.com/v1/deployment_runs`. The simplest call has no query string and no request body.

```bash
curl https://api.anthropic.com/v1/deployment_runs \
    -H 'anthropic-version: 2026-10-21' \
    -H 'anthropic-beta: managed-agents-2026-04-01' \
    -H "Authorization: Bearer $ANTHROPIC_API_KEY"
```

**Step 3: Check the two fixed headers.** The call pairs `anthropic-version: 2026-10-21` with the beta header `anthropic-beta: managed-agents-2026-04-01`. The equivalent calls on Claude Platform on AWS and on Google Cloud (Anthropic managed) send this same pair, so these two lines carry over if the script later moves to either platform.

**Step 4: Read the reply.** A 200 response is a JSON object with two top-level keys. `data` is an array of deployment run objects. `next_page` is an opaque pagination cursor, and it is null when no more results remain.

**Step 5: Continue if needed.** When `next_page` has a value, repeat the request and pass that value in the `page` query parameter. An invalid or expired cursor returns 400. Each page holds 20 runs by default, and `limit` raises that to at most 1000.